**How many sessions invoked a plugin?**

An admin who wants the number of separate sessions that invoked a plugin gets one figure for Claude Code and another for Cowork. Either figure can be null, which happens on aggregated rows when no distinct count is computable, so reporting code has to allow for a missing number. Both figures are named `distinct_session_plugin_used_count`. The Claude Code one sits inside `claude_code_metrics` and the Cowork one inside `cowork_metrics`, on each row from `GET /v1/organizations/analytics/plugins`, the Claude API's beta Get Plugin Usage endpoint.